**I'm new to the Claude Agent SDK. Is there one overall setting for how freely the agent uses its tools, or do I have to list every tool?**

There is an overall setting, called the permission mode, and it gives you global control over Claude's tool use. Six modes are supported:

- `default`: standard behavior, with no approvals granted by the mode itself
- `dontAsk`: denies calls that need approval
- `acceptEdits`: accepts file edits automatically
- `bypassPermissions`: bypasses permission checks, with some exceptions, and calls for caution
- `plan`: Claude explores and plans
- `auto`: a model classifier allows or blocks the actions it reviews

You can pick the mode when you call `query()`, and in a streaming session you can switch it while the session is running.